Removing a resource by ID on Claude Platform on AWS often needs an AWS IAM action whose verb matches the HTTP method. A `DELETE` to `/v1/sessions/{id}` is allowed by `DeleteSession`, and one to `/v1/user_profiles/{id}` by `DeleteUserProfile`. For `/v1/messages/batches/{id}` the action is `DeleteBatchInference`, for `/v1/skills/{id}` it is `DeleteSkill`, and for `/v1/files/{id}` it is `DeleteFile`. A telemetry destination at `/v1/organizations/telemetry_destinations/{id}` is removed under `DeleteAccountTelemetryDestination`, which is account-scoped and takes `Resource: "*"`. All six belong to the `aws-external-anthropic` namespace.